A bug appears only in remote runs, and a maintainer suspects a version mismatch with his laptop. He types a slash command into his Claude Code cloud session hoping for a list of tool versions, and he doesn't get one.

The version report comes from `check-tools`, a shell command installed on the session's VM. It is not a command typed with `/`. Because Claude runs all VM commands on the user's behalf, he writes a prompt such as "run `check-tools`" and gets the versions of most pre-installed tools.

Some tools are missing from that report, such as Ruby, PHP, bun, PostgreSQL, and Redis. For those, he asks Claude to run the tool's own version command, for example:

```bash
psql --version
```

Cloud sessions are available on Pro, Max, Ultra, and Team plans, and on Enterprise seats that include Claude Code.